**Q: Just got access to Claude on Microsoft Foundry, the option hosted on Anthropic. What can I use there to update the system instructions once a conversation is running?**

Use a mid-conversation system message in the Messages API: append an entry with `role` `"system"` to `messages` where the instruction should take effect. Microsoft Foundry (hosted on Anthropic) makes this available for Claude Fable 5.2, 5.1 and 5, Claude Mythos 5.2, 5.1 and 5, Claude Opus 5.6, 5.5, 5 and 4.8, Claude Sonnet 5.6 and 5.5, and Claude Haiku 5.5, thirteen models in total.

You may also read about the `system.message` event, which is how Managed Agents delivers the same feature. Managed Agents isn't listed for mid-conversation system messages on Microsoft Foundry (hosted on Anthropic), so plan around the Messages API.